# Questions authors ask about validation steps in Agent Skills

An Agent Skill packages instructions for Claude in a `SKILL.md` file, optionally with reference files and scripts. These answers cover how such a Skill gets its own work checked.

**What shape should the check take?**

Use a loop: run validator → fix errors → repeat. The instructions let Claude move forward only once validation passes. The pattern greatly improves output quality and catches errors early.

**My Skill has no scripts. Can it still validate anything?**

Yes. A reference document can act as the "validator". With a `STYLE_GUIDE.md`, Claude performs the check by reading the guide and comparing the draft with it. The instructions have Claude write according to the guide and then go through a checklist: consistent terminology, examples in the standard format, and every required section present. Each problem is recorded with a specific section reference, the content is revised, and the checklist is run again. The document is finalized and saved only after all requirements are met.

**What changes when the Skill includes code?**

A script takes over the validator role. In a DOCX editing Skill, Claude changes `word/document.xml` and immediately runs:

```bash
python ooxml/scripts/validate.py unpacked_dir/
```

A failure sends Claude to read the error message carefully, repair the XML and validate once more. After a pass, and not before, it rebuilds the file and then tests the resulting document:

```bash
python ooxml/scripts/pack.py unpacked_dir/ output.docx
```

**My workflow now has many steps. Where should it live?**

When workflows grow large or complicated, consider giving them separate files. `SKILL.md` then tells Claude which file to read for the task at hand.